A newly qualified nurse named Tobias wants to save for a deposit on a flat. He spends more than he plans to most months, and he holds a few investments that he has never really understood. He is looking for one place to work on all three problems.

Era Context, a personal finance plugin in the Claude marketplace, describes itself in terms that fit his case. Its listing calls it "a secure place to manage your finances" and names four things a user can do there: "Set up automations, fix overspending, figure out your portfolio, or tell Claude a goal and get your full financial life in context." These are the listing's own claims. Going by them, Tobias could begin with the overspending or the portfolio, or he could state his deposit goal to Claude. The listing's "Add to Claude" link opens in a new tab.